**Comparison: project and skill activity types in the beta Analytics API**

The Claude API's beta organization Analytics reference describes two families of project types and one family of skill types. Each family has an activity object that covers a given day and a group-by type that names the dimensions along which activity can be grouped.

| | Chat projects | Projects in the new projects experience | Skills |
|---|---|---|---|
| Activity object | `BetaAnalyticsProjectActivity` | `BetaAnalyticsSessionProjectActivity` | `BetaAnalyticsSkillActivity` |
| Unit | One project, one day | One project, one day | One skill, one day |
| Group-by type | `BetaAnalyticsProjectGroupBy` | `BetaAnalyticsSessionProjectGroupBy` | `BetaAnalyticsSkillGroupBy` |
| Dimensions | `"rbac_group_id"`, `"user_id"` | `"rbac_group_id"`, `"user_id"` | `"product"`, `"rbac_group_id"`, `"user_id"` |

Both project families accept the same two grouping dimensions. Skill activity adds a third, `"product"`, which neither project group-by type offers.

Two further types describe projects. `BetaAnalyticsProjectCreatorActor` represents the user who created the project and identifies that person by user ID and email address. `BetaAnalyticsSessionProjectStatus`, which belongs with the session project types, takes one of two values: `"active"` or `"archived"`.

The word "Session" in a type name separates the two project families. `BetaAnalyticsSessionProjectActivity` is defined specifically for projects in the new projects experience, while `BetaAnalyticsProjectGroupBy` is defined as a dimension for grouping chat project activity.

One more day-level object stands apart from these families. `BetaAnalyticsSingleDayActivitySummary` is the per-day entry in the /summaries response, whereas the three activity objects above each describe a single project or a single skill.